A nightly script at a wind farm operator lists what engineers did with Claude that day. The developer who maintains it is frustrated, since everything on the list has already happened by the time anyone reads it.

Inference hooks, a feature limited to Claude Enterprise organizations, move the decision ahead of the action. Anthropic calls the company's AI security server, an HTTPS service that answers allow or deny, with a request called a frame. The prompt frame comes before inference starts. The tool call frame comes before any tool call in the model's response runs, in organizations with **Validate tool calls** on. The file frame comes before a covered file is stored, in organizations with **Check files** on.

Whichever frame is sent, Anthropic holds off until the server responds or the verdict timeout elapses, so her rules have to produce an answer inside that wait.